Nothing crashes, yet the growing-text box on a pet-adoption site never grows. The site's profile writer was rebuilt on Claude Managed Agents, live previews are switched on with `event_deltas[]`, and the stream handler from the earlier Messages API version was kept as it was.

That handler looks for `content_block_delta`, the Messages API's name. Managed Agents live previews use a different wire format, so the old accumulator code does not carry over unchanged. Preview text arrives in `event_delta` events whose `delta.type` is `content_delta`:

```json
{"type": "event_delta", "event_id": "sevt_01abc...", "delta": {"type": "content_delta", "index": 0, "content": {"type": "text", "text": "Here is the summary"}}}
```

The adapted handler matches `event_delta`, reads `delta.content.text`, and appends it under the key `(event_id, delta.index)`. Once the buffered `agent.message` with the same `id` arrives, the handler drops the accumulated text and shows that message. The Python, TypeScript and Go SDKs include an accumulator helper that does this.